**Show me the builder nesting for submitting two Claude requests as one batch in Java. I keep losing track of the levels.**

There are three levels: `BatchCreateParams` is the batch, `BatchCreateParams.Request` is one entry with its `customId`, and `BatchCreateParams.Request.Params` holds that entry's model, token limit and messages.

```java
import com.anthropic.models.messages.batches.BatchCreateParams;
import com.anthropic.models.messages.batches.MessageBatch;

MessageBatch batch = client.messages().batches().create(BatchCreateParams.builder()
    .addRequest(BatchCreateParams.Request.builder()
        .customId("request-1")
        .params(BatchCreateParams.Request.Params.builder()
            .model("claude-opus-5-6")
            .maxTokens(16000L)
            .addUserMessage("Explain photosynthesis")
            .build())
        .build())
    .addRequest(BatchCreateParams.Request.builder()
        .customId("request-2")
        .params(BatchCreateParams.Request.Params.builder()
            .model("claude-opus-5-6")
            .maxTokens(16000L)
            .addUserMessage("Explain tides")
            .build())
        .build())
    .build());

System.out.println(batch.id() + " " + batch.processingStatus());
```

The Message Batches API is asynchronous, so `create` gives back a `MessageBatch` rather than Claude's answers. Keep `id()` for polling and fetching results, and read `processingStatus()` to see where the batch stands. Both imported classes live in `com.anthropic.models.messages.batches`.